**My colleague says I must interrupt the agent to clean up scripts after a thread is refused permission to run. True?**

Not for that error. The advice fits most stops in a Claude Managed Agents (beta) session with async tools, because scripts stay open after them, have no time limit, and accrue runtime while they work, until you interrupt the agent.

A thread that isn't allowed to run, or isn't allowed to use its model, is a different case. It produces an `exhausted` error, meaning a `session.error` event whose `retry_status` has the type `exhausted`, and that error doesn't count as a stop. The server itself ends that thread's scripts and closes their calls, including calls that were waiting on your answer.